The comps-analysis skill in Anthropic's anthropics/financial-services repository gives Claude separate instructions for two environments. Inside Excel as an Office Add-in, Claude should use Office JS directly through `Excel.run(async (context) => {...})`, write formulas with `range.formulas` rather than `range.values`, and set colors and fonts with `range.format.*`. No separate recalc step is needed, because Excel handles it natively. For a standalone .xlsx file, the skill calls for Python with openpyxl and formula strings.

Office JS:
```js
range.formulas = [["=E7/C7"]]
```

openpyxl:
```python
cell.value = "=E7/C7"
```